`allowedMcpConfigFlagServers` (Claude Code v2.1.359 or later) permits an app's `--mcp-config` servers while `disableSideloadFlags` is on, but it doesn't replace the `allowedMcpServers` allowlist. If an organization sets that allowlist, the app's server must be added there too. For Xcode in its default location, the entry is:

```json
{ "serverCommand": ["/Applications/Xcode.app/Contents/Developer/usr/bin/mcpbridge"] }
```

If the other stdio servers are listed by name, use this entry instead:

```json
{ "serverName": "xcode-tools" }
```